The English language arts reference of Anthropic's `k12-lesson-differentiation` skill selects the primary scaffold for below-level students according to the literacy task, not the grade level. A task-to-scaffold table guides the choice, which is made before the scaffold density cap (a limit of 1–2 embedded scaffolds per task) is applied. If a lesson spans multiple task types, the reference says to pick the scaffold for the task where below-level students most need support.